**Q: I went to Design systems settings on claude.ai to grab a link for `/design-sync`, but ours has a "Standalone" tag. A colleague says another one isn't listed at all. Now what?**

Both cases are handled the same way, and the next step depends on ownership. Standalone Claude Design at claude.ai/design has closed, so Claude Code's `/design-sync` needs the link of the artifact the design system moved to.

If you own the design system, check [whether and how you can move it](https://support.claude.com/en/articles/17440474-move-from-standalone-claude-design-to-claude), then return to **Design systems** settings and look for the link again. If someone else owns it, ask that person for the artifact's link. When it hasn't moved yet, send them the same move guide.